A research nurse drafting site procedures needs wording for what staff do when someone doesn't show up for a required appointment.

Section 7.3, Lost to Follow-Up, of the FDA clinical protocol template in Anthropic's clinical-trial-protocol skill (anthropics/healthcare repository) supplies example text, offered as a guide to customize:

```
[A participant will be considered lost to follow-up if he or she fails to return for <specify number of visits> scheduled visits and is unable to be contacted by the study site staff.
```

Angle brackets mark information the writer inserts, so each protocol sets its own number of visits. The example then lists what happens after a missed required visit. The site attempts to contact the participant and reschedule the visit within `<specify time frame>`, counsels the participant on the importance of maintaining the assigned visit schedule, and ascertains whether the participant wishes to and/or should continue in the study.